An IT administrator at a contract research firm keeps an inventory of every tool a connector adds to Claude, and she has so far logged only six search tools for a life sciences one. The Amass Connector in the Claude marketplace has 14 tools in total, so eight are missing from her list. Six of them retrieve a record, one for each data collection, or Core:

```
get_amass_biomedcore_record
get_amass_drugcore_record
get_amass_genecore_record
get_amass_patentcore_record
get_amass_regulatorycore_record
get_amass_trialcore_record
```

The other two are `get_amass_regulatorycore_document_section` and `send_feedback`. RegulatoryCore, the collection of FDA and EMA approvals, is the only Core with a second retrieval tool, named for document sections. Six search tools, six record tools and these two make 14.